**Can we have Anthropic push a notification when it restricts or bans one of our user profiles? I see event names for that.**

You can subscribe, but nothing will be pushed. The organization webhooks beta on the Claude API lets you create an endpoint whose `enabled_events` lists `user_profile.enforcement_action_opened` and `user_profile.enforcement_action_resolved`. Delivery of these two user profile events isn't live, and Anthropic doesn't send them. Registering the endpoint and building a handler for them is allowed.

To learn about enforcement actions, meaning a restriction or ban on a profile, list your user profiles by enforcement status. Any profile that doesn't appear in those lists has no open action. Run this check at a regular interval, such as once a day.